Profiles in a concert-alert app hold values like "USA" and "PST", and the developer copies them into requests so that live lookups match each fan's area. Both values have the wrong format for Claude's web search tool.

Inside the tool's `user_location` object, which localizes search results, `country` takes a two-letter ISO 3166-1 alpha-2 code. "USA" must become `US`. The API rejects an unsupported country code with a 400 error, so the app should handle that response. The `timezone` field takes an IANA time zone ID, so a West Coast fan's "PST" becomes `America/Los_Angeles`.

The corrected Messages API tool definition:

```json
{
  "type": "web_search_20250305",
  "name": "web_search",
  "user_location": {
    "type": "approximate",
    "country": "US",
    "timezone": "America/Los_Angeles"
  }
}
```

The `type` must be `approximate`, and at least one of `city`, `region`, `country` or `timezone` is required.